A community radio station copies the TypeScript reference custom tool loop for Claude Managed Agents into its playlist planner. This is the client pattern that approves and runs an agent's tool calls. The process starts, prints nothing and quits, and the project still pins an old SDK release.

Two preconditions need checking. The first is the package version: the loop needs `@anthropic-ai/sdk` 1.19.0 or later, because 1.19.0 is the first version with permission policies on custom tools.

The second is ordering. The `user.message` event that asks for the new playlist must be sent before the loop starts. On startup the loop reads the session's history, and it ends at once if the last turn there is over. The station's session holds only last week's finished turn, so without a new message the loop correctly concludes that nothing is left to do.